The `events/*` requests of the Model Context Protocol (MCP) Events extension, such as `events/list`, `events/poll`, `events/stream` and `events/subscribe`, always start from the client. SEP-3415 (created 2026-10-05, for protocol revision `2026-07-28` and later) states that a client MUST NOT send them unless the server has advertised `io.modelcontextprotocol/events`. Should one arrive at a server that does not offer the extension, the server replies with error `-32601` (Method not found).